**Q: I'm new to this. If my MCP client uses a "JWT bearer assertion," do I have to send my private key to the auth server so it can check who I am?**

The private key stays with your client. In the OAuth Client Credentials extension for the Model Context Protocol (MCP), a JWT Bearer Assertion, defined in RFC 7523, is a token that the client signs with its private key and presents as proof of identity. The authorization server, which issues access tokens, validates the signature with the client's registered public key. Only the signed token travels in the request. This is one reason assertions are the extension's recommended format over client secrets: they don't require transmitting the signing key, and they are short-lived.